**I swapped a real value in for `o-xxxxxxxxxx`. Is the published EFS CloudFormation template deployable now?**

No. The copy of the Amazon S3 template in Anthropic's documentation is for review only, and `o-xxxxxxxxxx` is a stand-in for Anthropic's AWS organization ID. For a customer-held bucket with Enterprise Frontier Safeguards (EFS), your customer runs only the file from the **Connect storage** dialog box in the Claude Console.

The published copy is still useful because it shows each role's full policy. The template defines seven IAM roles, all named `anthropic-efs-${RoleDigest}-` plus a suffix: `ingest`, `read`, `maintenance`, `media-erasure`, `verify`, `transcripts` and `review`. The transcripts role, for example, is `anthropic-efs-${RoleDigest}-transcripts`.